**Scripting a deploy check: how do I read an EFS bucket's state without opening the Console?**

*We use Amazon S3 as customer-owned storage, and our tooling is Python. Do I need separate credentials?*

Use the Admin API with the same credentials you used to set up customer-owned storage. For an Amazon S3 bucket in Enterprise Frontier Safeguards (EFS, in beta), the Python SDK retrieves it by ID:

```python
client = anthropic.Anthropic()

storage = client.beta.organization.external_storage.retrieve(
    "estrg_01SDCCSbTxrXDpWc1phhtcfK"
)

print(f"status: {storage.status.type}")
```

Swap the sample ID for your own bucket's ID. The printed value, `status.type`, shows where the bucket is in its lifecycle: `pending_configuration`, `available`, `active`, or `draining`.